Account leads at a marketing agency keep exporting screenshots of Claude conversations for clients, because their Team plan won't let them invite anyone from another company. They ask their admin for a better way.

The admin setting Share chats externally addresses this on Claude Team and Enterprise plans. It lives in Organization settings > Data and privacy, in the Sharing section, is off by default, and applies only while Share chats is on. Once enabled, members can invite anyone outside the organization by email. Each client signs in with the invited address and sees a view-only snapshot of that chat.

Switching it off later removes outsiders' access to shared chats, and switching it on again doesn't restore that access. The setting isn't available for HIPAA-ready organizations or those using customer-managed encryption keys.